A development manager asks where to attach a tag to a designed binder, how to produce it, and how long it would last in the body. Item B8 of Anthropic's binder-gauntlet skill, format and manufacturability, checks which terminus is solvent-exposed and ≥ 15–20 Å from the interface, for tag, Fc or albumin-binder attachment. It notes the implied expression host (Cys-free with no glycosylation points to E. coli), A280 measurability (whether Trp/Tyr are present), and the gene-synthesis complexity of a codon-optimised gene: GC%, repeats and homopolymers.

On pharmacokinetics (PK), it states the intended therapeutic or imaging format and its implication. An unmodified protein < 30–50 kDa is renally filtered, with a half-life of order minutes to hours. Half-life comes from format (Fc, albumin binding, PEG/polypeptide fusion), not sequence. The skill says not to report a "predicted PK" beyond this.